Reading through a course's code on a slow afternoon, a penetration tester spotted something that looked like it could be exploited. His habit with ordinary bugs was to open a public ticket, and he paused before doing the same here.

For the Bedrock edition of Anthropic's Prompt Engineering Interactive Tutorial, a potential security issue takes a different route from a normal bug. The contributing guidelines ask whoever discovers one to notify AWS/Amazon Security through the vulnerability reporting page at http://aws.amazon.com/security/vulnerability-reporting/. They add, with emphasis, "Please do **not** create a public github issue." The GitHub issue tracker is where the project takes bug reports and feature suggestions, but his finding belongs on the AWS reporting page, so he closed the draft issue and filed it there.